**Q: Claude Code says my organization sign-in has ended. I only set this up a few weeks ago. I assumed it was permanent, so did I get removed?**

That message is expected, because a Claude Code sign-in to an organization managed in the Enterprise Admin Console lasts up to about a month. Sign in again and select your organization in the browser:

```text
claude auth login
```

If your organization also has a second sign-in for its gateway, Amazon Bedrock proxy, or cloud provider, repeat that too. Run `/login` in Claude Code. If you use VS Code and that sign-in goes through your identity provider, Google, or Microsoft Entra ID, run `claude auth login --organization-gateway` in a terminal instead.